StubHub reduced the cost of its customer service operations by over 30% with Claude, according to Anthropic's case study of the live event ticket marketplace. The case study says StubHub reached this saving by optimizing those operations and that response quality improved at the same time. StubHub uses Claude through the Claude Platform.